Sixty-one percent of financial services firms were using or assessing generative AI, and 89% reported that AI had raised revenue while lowering costs. Both figures come from a survey that NVIDIA conducted, dated 2026. Anthropic quotes them in the foreword of "Claude for the financial industry," its guide to using Claude in financial services.